A real project ID can still be refused when the Claude Compliance API lists remote sessions, meaning those run in the cloud, by project. Classic projects are not supported by the filter on `GET /v1/compliance/apps/sessions/remote`, which takes IDs from the new projects experience only. For a classic project, the 400 `invalid_request_error` reads:

```text
project_ids[] does not take this kind of project yet. Each session names its project in claude_project_id.
```

A value that is not a valid project ID gets different wording: `project_ids[] holds a value that is not a valid project id.`